Media types accepted for images by Claude vision number four: `image/jpeg` for JPEG, `image/png` for PNG, `image/gif` for GIF and `image/webp` for WebP. In a base64 image source on the Claude API, the value goes in the `media_type` field. Animation is unsupported, so an animated file is reduced to its first frame. This Python source dictionary declares a WebP image, with `image_data` holding the base64 string:

```python
{"type": "base64", "media_type": "image/webp", "data": image_data}
```